**Threat-modeling self-hosted Managed Agents. What is Anthropic unable to do for us?**

Four things are beyond Anthropic's reach once tools run on your infrastructure under `config.type: "self_hosted"`:

1. Fast-revoking a leaked environment key (`ANTHROPIC_ENVIRONMENT_KEY`). Store it in a secrets manager and rotate it on exposure.
2. Verifying your container image or its supply chain.
3. Sandboxing tool execution inside your container. Hardening the container and giving the tool process least privilege fall to you.
4. Enforcing retention after tool output reaches your infrastructure. Log retention and redaction are yours to set.

List each of these as a customer-owned control in your model. Anthropic still runs the agent loop on its orchestration layer, and tool inputs and outputs still flow to its control plane so that the model can see results.